`maxEffort` and `labelOverride` are attributes of an `inferenceModels` entry in Claude Desktop on 3P. `maxEffort` sets the highest effort level offered for the model: `low`, `medium`, `high`, `xhigh` or `max`. Claude Desktop hides higher levels and never requests them, and an unrecognized value means low. `labelOverride` is the text shown in the model picker; left blank, the name is auto-formatted from the ID.

```json
[{"name": "claude-sonnet-5", "labelOverride": "Team Sonnet", "maxEffort": "high"}]
```